During a review, a security analyst named Odile writes that a listed token can no longer reach Anthropic at all, now that the proxy masks it. A colleague asks whether that holds for every request.

It doesn't. Redaction in the self-hosted Agent Proxy changes what Anthropic's check sees, and it leaves the values in a forwarded request unchanged. When a request goes to one of Anthropic's own hosts, the real values of whatever is redacted still reach Anthropic or the provider that serves the site.

The two redact settings, `SELF_HOSTED_AGENT_PROXY_REDACT_HEADERS` and `SELF_HOSTED_AGENT_PROXY_REDACT_QUERY_KEYS`, have two further gaps. They don't apply to request paths, so a token embedded in a path is not masked. They also don't apply to the GitHub traffic the proxy relays, which goes to Anthropic with its values. Odile's review should list all three cases.